On a desktop with applications that can send, pay or delete, a single click may be consequential, so a person should approve clicks in addition to keystrokes. Code cannot make that judgment from the call alone. An input like `{ coordinate: [640, 360] }` for `left_click` says where the pointer goes and nothing about the effect. The tool and its input are all that reach the approval callback, which is the `confirm` option of `computer_toolset_20260801`, the beta computer toolset in the Anthropic TypeScript SDK.